Priya runs a small policy research shop and has grown used to dropping long reports into Claude.ai and asking for a summary. Now she wants a Python script that does the same thing without opening a browser. Anthropic's Claude Cookbook has a notebook for exactly this job, titled "'Uploading' PDFs to Claude via the API" and published on August 15, 2023. It mocks up the PDF upload feature of Claude.ai through the Claude API and tests the result by summarizing a long PDF.

Priya can follow its steps in order. She installs the `anthropic` Python package, creates a client, converts the PDF file to base64, places it in a PDF document block next to a text prompt, and calls `client.messages.create` with the model `claude-sonnet-5-5`.